**Only the first of my five Claude cache breakpoints hit (four are 1-hour, the last is 5-minute). How is that request charged, and what if none had hit?**

Your pattern is 1h hit, 1h miss, 1h miss, 1h miss, 5m miss. Say the first breakpoint sits at token 6,000, the last 1-hour one at 21,000, and the 5-minute one at 25,000. The Claude API bills:

- 6,000 tokens as cache reads, up to the last hit (position `A`).
- 15,000 tokens as 1-hour cache writes, from `A` to the last 1-hour breakpoint.
- 4,000 tokens as 5-minute cache writes, from there to the 5-minute breakpoint.

Had every breakpoint missed, `A` would be zero and nothing would be read. The cached prefix would consist of writes alone: 21,000 tokens of 1-hour writes and 4,000 tokens of 5-minute writes.